**Q: Before I wire this up to a spreadsheet, which details does the Claude Compliance API give me about each person in the organization?**

Each member object from the List organization users endpoint (`GET /v1/compliance/organizations/{org_uuid}/users`) has five fields:

- `id` is the user identifier, a tagged ID such as `user_01WxYzAbCdEfGhJkMnPqRsTu`.
- `created_at` is the timestamp of the user account's creation.
- `email` is the user's current email address.
- `full_name` is the user's current full name.
- `organization_role` is the user's built-in role within the organization.

A single entry in the response's `data` array looks like this:

```json
{
  "id": "user_01WxYzAbCdEfGhJkMnPqRsTu",
  "created_at": "2025-03-12T18:22:41.123456Z",
  "email": "jane.doe@example.com",
  "full_name": "Jane Doe",
  "organization_role": "admin"
}
```